**Running Claude tool calls without reasoning**

Two thinking types in the Claude API leave reasoning out of a tool loop, both ahead of the opening tool call and following each tool result. They differ in what is said about progress updates. If an application wants no thinking at those positions, the type that yields none is `"disabled"`. If it wants progress updates that come back with text, still without reasoning, the type that supplies them is `"between_tools"`.